# How to install a Claude Code plugin from its author's marketplace

These steps apply when a plugin lives in a third-party marketplace, meaning a plugin catalog that its author publishes instead of Anthropic. Both commands run inside a Claude Code session.

**1. Check before you add.** Third-party marketplaces get no review from Anthropic. Read Claude Code's "Plugin security and trust" guidance first. It describes what a plugin is able to do on your machine and how to review one ahead of installation.

**2. Add the marketplace.** Give Claude Code the repository as owner and repository name:

```
/plugin marketplace add <owner>/<repo>
```

**3. Note the name that appears.** After the marketplace has been added, Claude Code prints its name. The next command needs that name.

**4. Install the plugin.** Type the plugin's name, then `@`, then the printed marketplace name:

```
/plugin install <plugin>@<marketplace-name>
```

The order is fixed: adding the repository comes first, and installing comes second.

As an illustration with made-up names, suppose an author keeps a marketplace in the repository `example-author/toolbox`, and it lists a plugin called `example-linter`. You add the repository, Claude Code reports that the marketplace is named `example-tools`, and you install with that name:

```
/plugin marketplace add example-author/toolbox
/plugin install example-linter@example-tools
```

The first line identifies a repository, and the second uses the name that Claude Code printed.